A repository you check out shouldn't be able to control certain parts of your Claude Code environment, so Claude Code discards those variables when they come from a project or local settings file. Only a handful of telemetry-off values survive. The shell, `~/.claude/settings.json`, and organization-managed settings are the places where such variables belong. If an entry in a repository's `env` block seems to have no effect, the warning about the dropped variable shows up under this command:

```bash
claude --debug
```